An HVAC contractor named Renee opens a lead list and sees only names with decimals beside them. The numbers give her nothing to say when someone answers the phone.

The lead-finder skill in Anthropic's Small Business plugin tells Claude to show the rank and the reason, not the arithmetic. Owners want to know why a company is number three, and they do not want to see a weighted formula. The skill's example of a bad entry is:

```
Ridgeline Property Group — score 8.4
```

Its good version of the same lead is:

```
3. Ridgeline Property Group — 6 buildings, 18 miles out.
   Filed a permit for a 7th on Mar 14. Their current HVAC vendor has
   three 2-star reviews this quarter. Contact: Dana Whitfield, Facilities
   Director, direct line verified.
```

That illustrative entry gives rank, size, distance, a dated trigger, the current vendor's poor reviews and a named, verified contact.